# Decision guide: what to return from a Claude Code task hook

Claude Code has two hook events for tasks: `TaskCreated` when one is being created and `TaskCompleted` when one is being marked done. A hook signals its verdict through an exit code or through JSON, and the same signal has different effects on the two events.

| Signal | On `TaskCreated` | On `TaskCompleted` |
| :- | :- | :- |
| Exit code 2 | Task deleted; stderr text returned to Claude as the tool's error | Task not marked completed; stderr message fed to the model as feedback |
| `{"decision": "block", "reason": "..."}` | Task deleted; `reason` returned as the tool's error | Task stays open; Claude receives `reason` and keeps working |
| `continue: false` | Ignored; Claude keeps working | Depends on the trigger (below) |

**You want a task never to exist.** Block in `TaskCreated`. Exit code 2 and the JSON decision both remove the task, and they differ only in where the message comes from.

**You want more work done on a task.** Block in `TaskCompleted`, either with exit code 2 and a stderr message or with a `block` decision and a `reason`.

**You want an agent team teammate to pause with the task unfinished.** Return `{"continue": false, "stopReason": "..."}` from `TaskCompleted`. At the end of the teammate's turn, the teammate goes idle and the task remains in progress. This holds even when another of your `TaskCompleted` hooks blocks. The `stopReason` text shows up in the teammate's transcript. The signal has no effect when the event came from a `TaskUpdate` call, because Claude Code ignores it there.

**You want to halt Claude at creation time.** `continue: false` cannot do that from `TaskCreated`.